**What to hand over when you aren't an Owner**

Suppose you run the certificate authority (CA) for a Claude Enterprise MCP tunnel but hold neither the Owner nor the Primary Owner role. Pass `ca.crt` to someone who does, and don't share the CA key, which has to stay secret. That person goes to https://claude.ai/admin-settings/tunnels, which is **Organization settings > Tunnels** in claude.ai, opens the tunnel's page, and adds your file with **Add certificate**.